A plugin marketplace source pinned to a branch, tag, or commit isn't allowed by `{ "source": "github", "repo": "acme-corp/*" }` in Claude Code's `strictKnownMarketplaces`, because an allowlist owner wildcard that omits the pin matches only unpinned sources. Adding a pin to the entry narrows it to sources carrying exactly that value. Placed in `blockedMarketplaces` instead, the unpinned wildcard blocks every branch, tag, and commit of the matched repositories. The field that holds the pin is `ref`, and owner wildcards require Claude Code v2.1.223 or later.